An administrator at a publishing house needs to let an existing agent environment reach its MCP servers. Worried about wiping other settings, she plans to fetch the whole configuration, edit one line and send everything back.

For a `cloud` environment in the beta Claude API, resending everything is unnecessary. Fields of the `cloud` config, and of the `limited` network params inside it, default to null, and on update any omitted field keeps its existing value. Leaving out `packages` preserves the package lists, and leaving out `networking` preserves the network policy. Her updated config can be this small:

```json
{
  "type": "cloud",
  "networking": {
    "type": "limited",
    "allow_mcp_servers": true
  }
}
```

Here `allowed_hosts`, `allow_package_managers` and `packages` stay as they were. At creation there is nothing to preserve, and `allow_package_managers` defaults to `false`.